Sixty seconds is the window that a Zoom RTMS signaling server gives for reconnecting, and 65 seconds is the media server's keep-alive tolerance before a timeout. A dropped socket stays dropped unless the app retries, since RTMS has no auto-reconnect. In the Zoom Plugin for Claude, the sample retry fires when the WebSocket emits `close` and doubles its wait each time, capped at 30,000 ms by `retryDelay = Math.min(retryDelay * 2, 30000)`. This approach is exponential backoff.